# Reference card: signals a Claude Sonnet 5.6 response parser should recognize

This card is for Messages API code that uses structured outputs (a JSON schema for the answer) or strict tool use (tools marked `strict: true`). Upgrade to the latest SDK version first, and test the stop reason before touching any content.

| Signal | What to do |
|---|---|
| Stop reason `end_turn` | The JSON output can be used. No other stop reason qualifies. |
| Stop reason `tool_use` | Tool calls can run. No other stop reason qualifies. |
| Stop reason `schema_enforcement_failed` | Throw the response away and retry, with a cap on attempts. |
| JSON error from `client.messages.parse()` | Catch it. Both the Python and TypeScript SDKs can raise it. |
| HTTP 429 or 529 | Retry. The API can send these while compiling a JSON output schema. |
| Entries in `input_transformations` | Note them as thinking blocks the API dropped. |

**About `schema_enforcement_failed`.** It marks the rare response that doesn't match the schema. The earlier Sonnet and Haiku models that migrate to Claude Sonnet 5.6 don't return it, so existing handlers have no case for it. On Amazon Bedrock, the mismatch arrives as an error instead.

**About `input_transformations`.** The API normally rejects a request whose system prompt, tools, or earlier messages changed ahead of a returned thinking block. With the `thinking-binding-controls-2026-08-01` beta header and `prefix_mismatch_behavior` set to `"drop_block"`, it drops the failing blocks and lists them in this top-level array.

**Extracting the JSON.** Take it from the last `text` block, since an earlier one can contain unfinished JSON. Look fields up by key, because Claude Sonnet 5.6 might not emit them in schema order.